A project's `.env` file can put an outdated API key into your shell without any explicit action on your part, because direnv, dotenv shell plugins, IDE terminals, and similar tools can load it. When the API rejects that stale key, Claude Code reports `Invalid API key · Fix external API key`. Listing the Anthropic-related variables in the same shell reveals whether such a key is present: use `env | grep ANTHROPIC`, or `Get-ChildItem Env:ANTHROPIC*` if the shell is PowerShell.